A writing assistant for crime novelists runs on Claude Fable 5, and occasionally a request is declined instead of answered. The developer's patch is a wrapper function: it spots the declined request, swaps in a second model name, and sends everything again. The wrapper has grown into code that nobody wants to maintain.

Claude Platform has a parameter for this job. A classifier refusal is a request declined by a classifier, and the `fallbacks` parameter is a way to handle one when building with Claude Fable 5: it retries the request on another Claude model. That is the step the wrapper performs by hand.

The developer picks which Claude model should take the second attempt and uses `fallbacks` for the retry. The primary model stays `claude-fable-5` on the Claude API.